With two added hosts on a Claude Enterprise MCP tunnel, take one of them away before setting up the second install for a certificate option change. The reason is a maximum that covers every install of the tunnel together: when more than three pods and hosts are present, one of them can be refused. Those pods and hosts are called tunnel clients, and the removal keeps you within three.